**Garbled bus times in a transit helper**

A city transit app has a tool that returns departures as a loosely formatted sentence, and its description says only "gets bus times." Claude Haiku 5.5 calls it through programmatic tool calling, in which Claude's Python invokes tools inside a code execution container (`code_execution_20260120` or later). The script often fails to pull the times out.

Tool results reach that code as strings, and the code deserializes them. Two fixes apply: return string data that Claude can deserialize, such as JSON, and document the output format, including structure and field types, in the tool description.

```json
{
  "type": "tool_result",
  "tool_use_id": "toolu_01",
  "content": "[{\"route\": \"14\", \"minutes\": 6}]"
}
```

The description would then state that the tool returns a JSON array of objects, each with a string `route` and a numeric `minutes`.